**Create or reuse: finishing a first Claude sign-in**

Whether a first-time Sign in with Claude (beta) user gets a fresh account or an existing one depends on their email address. When nobody in your database has it, show the user your privacy policy and your own terms before making the account. When an account does have it and the ID token carries `email_verified` as `true`, reuse that account without asking for a login. Before opening your own session in either case, save the ID token's per-app identifier on the account. That identifier is `sub`.